**The EFS Terraform file for Google Cloud: what one apply creates**

The Terraform setup file for Enterprise Frontier Safeguards (EFS, beta) on Google Cloud builds the resources that customer-owned storage runs on. Applying it creates:

- the bucket itself,
- a Cloud KMS key at the `HSM` protection level, which encrypts the bucket,
- custom roles,
- grants to Anthropic's accounts.

It also readies the bucket to hold Transcripts and Safety Cases. You download the file from the Claude Console, where it is named `customer-bucket-setup-gcs.tf`.